Kenji maintains an open-source charting library, and new contributors keep asking how much they must write about each piece of code they submit. He wants a fixed checklist instead of answering case by case.

A usable model appears in the sample `code-standards` skill of `code-quality`, the made-up example Claude Code plugin in the plugin-dev plugin's plugin-structure skill (anthropics/claude-plugins-official). Its "Documentation Requirements" cover two levels.

Every function must describe its purpose, its parameters with their types, and its return value with its type. Public functions must also include example usage; the skill attaches that item to public functions only.

Every module must state its purpose, give an overview of its public API, show usage examples and list its dependencies.

Kenji can place these two lists in his own skill's `SKILL.md` so that contributors and reviewers check against the same items.